**Where the Code with Claude workshop materials are kept**

Anyone looking for the materials from Anthropic-run Code with Claude workshops can find them on GitHub under the Apache License 2.0. Two conditions apply to the collection: nobody maintains it, and it does not take contributions. The README puts this as "Not maintained and not accepting contributions." The repository is named `anthropics/cwc-workshops`.